# Decision guide: `--server-card` or `server-card/check` in the MCP Inspector CLI

Both features of the MCP Inspector CLI start from a Server Card, the JSON document that describes a remote MCP server. They answer different questions and can't be combined in one run.

**Choose `--server-card <url>` to talk to the server.** It connects using the URL and headers from the card. Give it a card URL, or an MCP endpoint URL whose `<url>/server-card` location is then tried.

**Choose `--method server-card/check <target>` to audit the hosting.** It prints a per-check report and never connects:

```bash
mcp-inspector --cli --method server-card/check example.com --format json
```

**If all you have is a domain,** only the check can look it up in a catalog. It accepts a bare domain and reads `https://<domain>/.well-known/ai-catalog.json`, and it also takes a card URL or any URL ending in `/.well-known/ai-catalog.json`. It checks the first 20 listed cards and marks the others skipped. Connecting offers no AI Catalog discovery, because choosing an entry depends on the web client's picker.

**If you need to know whether a card exists,** note how differently the two behave:

- `--server-card` treats absence as an error. With no card at the URL or its `/server-card` location, it exits `1` with `usage` and lists what it tried. Network errors, server errors and a lapsed `--connect-timeout` give exit `4` (`server_card_unavailable`), and an address refused by the destination guard gives exit `12` (`fetch_refused`).
- `server-card/check` reads a `400`, `404`, `405`, `406` or `410` as "no card offered", skips the rest and exits `0`. In CI, a missing card or mistyped URL therefore passes unless the report is examined too.